Hana builds a coaching tool for public speakers who rehearse over Zoom. She wants her server to receive the camera feed of only the person presenting. When she tries to add a second speaker, the first one's feed stops.

That matches how Zoom Realtime Media Streams (RTMS), Zoom's live media pipeline, is described in the zoom-rtms skill of the partner-built Zoom plugin in anthropics/knowledge-work-plugins on GitHub. Since the March 2026 protocol changes, RTMS can stream one participant's camera feed when `data_opt` is set to `VIDEO_SINGLE_INDIVIDUAL_STREAM`.

The skill warns that this mode supports only one participant at a time. A new `VIDEO_SUBSCRIPTION_REQ` overrides the previous selection instead of adding to it. Hana can therefore move from one speaker to the next by sending a new request, but this mode won't give her two individual feeds together.